**The Browser pane in Claude Desktop's Code tab**

The Browser pane displays a running app inside the Code tab of Claude Desktop. A user can interact with the app there directly and can watch Claude verify its changes as it takes screenshots, inspects the DOM, clicks elements, fills forms, and fixes what it finds broken. The **Dev servers** menu in the pane's header starts or stops servers and can stop all of them at once; that menu is unavailable in SSH sessions. When Claude starts a server in a local session and the pane stays closed, clicking **Open** on the server's chat card brings it up.